# Decision Guide: Per-User Claude Code Costs on Cloud Providers

When Claude Code runs on Amazon Bedrock, Google Cloud's Agent Platform, or Microsoft Foundry, usage is billed per token to your cloud account, and the spend controls are in that provider's billing console. Anthropic's analytics dashboards and the Claude Code Analytics API do not cover this usage, because Claude Code sends no metrics from your cloud back to Anthropic. Three options let you attribute cost to individual developers.

**Choose OpenTelemetry if you want the data in your own observability stack.** Each developer's machine exports metrics to a system that you operate. You get token counts, costs, and tool activity per user, and the approach works whichever provider serves the model.

**Choose a Claude apps gateway if you also want per-user spend limits.** This gateway is self-hosted. On these three providers it supplies per-user usage attribution, OTLP metrics (the OpenTelemetry format) with token counts, and spend limits for each user.

**Choose an LLM gateway if spend per key is the unit you want to track.** All Claude Code traffic passes through a proxy, which records spend against each key. Several large enterprises reported using LiteLLM, an open-source tool, for this purpose. LiteLLM has no affiliation with Anthropic and has not been audited for security, which should weigh in the decision.

| Need | Option |
| - | - |
| Tool activity per user, on any provider | OpenTelemetry |
| Attribution plus per-user spend limits | Claude apps gateway |
| Spend tracked per key through a proxy | LLM gateway |